# Office hours: "The sandboxes started, so DNS is blocked, right?"

**Engineer:** We run self-hosted Claude Managed Agents on Kubernetes. Our sandboxes, the pods that run agent commands, passed their startup checks in `gateway` mode. Does that prove they can't use DNS?

**Mentor:** No. In `closed` and `gateway` modes, a sandbox tries `1.1.1.1` and `2606:4700:4700::1111` on TCP ports 53, 80, and 443, along with known node and cloud DNS addresses, and refuses to start if any connects. The test of cluster DNS, the servers named in the pod's `/etc/resolv.conf` on TCP port 53, runs only in `closed` mode.

**Engineer:** Our platform team has a network policy that grants every pod cluster DNS.

**Mentor:** That policy lets sandbox code carry data out inside lookups. In both `closed` and `gateway` modes, exclude pods with the label `anthropic.com/role: sandbox` from it.

**Engineer:** Would switching `egress.mode` to `closed` catch the mistake automatically?

**Mentor:** You can't count on it, because the startup checks can miss this access. The documentation in your release archive has DNS checks. Run them at install time and again each time a policy changes.

**Engineer:** With DNS handled, is a `closed` sandbox sealed?

**Mentor:** Data still has ways out. Code that arrives with its own key or token for your server can store data on that server, for example. Three things belong before real agent work: confirm that pings are blocked, keep sandboxes off cluster DNS, and read about the mode's other limits in that same archive documentation.